In CloudFormation it's `ReviewExpiryDays` and in Terraform it's `review_expiry_days`: the count of days after which Safety Case files and your team's responses expire in a customer-owned Amazon S3 bucket for Enterprise Frontier Safeguards (EFS, beta). Left alone it is 2,555, about 7 years, and the ceiling is 9,999. Expiry happens whether or not a file's review is complete, so ask your Anthropic account team before setting a low number.